The lockfile of a pet-adoption matching site lists `@anthropic-ai/sdk` twice: once at 1.0.0 and once at an older version that nobody asked for. The TypeScript project had just upgraded to reach Claude API version `2026-10-21`, and it also depends on `@anthropic-ai/vertex-sdk`, which was left untouched.

That package explains the duplicate. Versions before v1 of `@anthropic-ai/vertex-sdk`, `@anthropic-ai/bedrock-sdk`, `@anthropic-ai/foundry-sdk`, `@anthropic-ai/aws-sdk` and `@anthropic-ai/google-cloud-sdk` need an `@anthropic-ai/sdk` below 1, so the package manager installs a second, older copy for them.

The fix is to move `@anthropic-ai/vertex-sdk` to v1, which needs v1 of `@anthropic-ai/sdk`, in the same upgrade. The same applies to the other four packages. Projects calling Claude models numbered 4.6 or lower on Amazon Bedrock are the exception and keep their current SDK version.